**Q: I have meeting notes as a plain string. Can I hand them to my agent as a document in the first message when I create a Claude Managed Agents session on Amazon Bedrock, or do documents have to be PDFs?**

They don't have to be PDFs. In the beta Create Session request (`POST /anthropic/v1/sessions`), a `user.message` in `initial_events` can hold a `document` block with a plain text source. Set `media_type` to exactly `"text/plain"` and put at least one character in `data`. The block also takes an optional `title` and an optional `context` string, which gives the model additional context about the document.

```json
"initial_events": [{
  "type": "user.message",
  "content": [{
    "type": "document",
    "source": {
      "type": "text",
      "media_type": "text/plain",
      "data": "Launch moved to the second week of the month."
    },
    "title": "Planning meeting notes",
    "context": "Notes from the weekly planning meeting."
  }]
}]
```

The PDF requirement applies to base64 documents.